A sales manager named Tomás has Claude summarizing his inbox without trouble, and now he wants it to send the replies too. He asks his administrator, Ines, what decides whether Claude may do that.

With the remote Microsoft 365 connector for Claude Desktop on 3P, sending mail is a write action. Claude can take a write action for a user once the matching write scope, a Microsoft Graph permission such as `Mail.Send`, is approved for that user on the Anthropic connector app. Ines finds that app in the Microsoft Entra admin center under **Enterprise applications**, where it is listed as **M365 MCP Server for Claude**. Its **Permissions** page shows which scopes are approved. This holds for the connector service at `microsoft365.mcp.claude.com`; on a FedRAMP or GovCloud deployment, Ines would contact her Anthropic representative about write actions.